Seven destinations are available for putting a customer support AI Agent live: the user's website, email, Slack, Instagram, Telegram, Discord or WhatsApp. That list comes from the Claude marketplace listing for the plugin that builds the agent from the user's website and deploys it to those channels. The plugin's name is Quickchat AI.